**Q: I inherited a very old Python script that reads `cost_usd` from the SDK's responses. Is that still the right field name?**

No, the name to use is `total_cost_usd`. Version 0.0.13 of the Python Claude Code SDK renamed `cost_usd` to `total_cost_usd` in API responses. That SDK was itself renamed the Claude Agent SDK in version 0.1.0. Any code that reads `cost_usd` reflects releases before 0.0.13, so change those references to `total_cost_usd` when running 0.0.13 or later. Since a script that old predates 0.1.0, check it for that release's breaking changes too, such as `ClaudeCodeOptions` becoming `ClaudeAgentOptions`.